The dashboard at an online tutoring service has shown no Claude traces since morning. Wen, who maintains it, has three questions about the place those traces go: how it is set up, whether it is switched on, and how recent deliveries went.

A single call in the Claude API's beta Telemetry Destinations endpoints covers all three. A telemetry destination is an OpenTelemetry destination registered for an organization, and Wen retrieves hers by putting its ID in the path:

```
GET /v1/organizations/telemetry_destinations/{destination_id}
```

The request reads the destination's configuration, its state, and its most recent delivery results. The state says whether the destination receives deliveries. Wen reads the delivery results knowing that these values can lag behind the latest deliveries.